An analyst at a small logistics firm is comfortable writing database queries and wants to ask questions of the rows in public tables, beyond reading dataset descriptions. He wonders whether a Claude plugin for government portals offers query tools. CKAN MCP Server, an MCP server for CKAN-based open data portals such as data.gov, has two DataStore tools, and its marketplace listing describes DataStore queries as being for tabular data analysis. The tools are `ckan_datastore_search` and `ckan_datastore_search_sql`. The second carries SQL in its name, which makes it the one closest to the analyst's habits. CKAN MCP Server also includes a third query tool, `sparql_query`. That name stands out among the 20 listed tools because it alone lacks the `ckan_` prefix. The analyst can get all three through the "Add to Claude" button at claude.com/marketplace/plugins/ckan-mcp-server.